**Q: I'm new to this. Some of my tasks can't start until others are done. Can Saga represent that, or do I have to mark things as blocked by hand?**

Saga can represent it. Saga — Project Tracker for AI Agents, a project tracker plugin in the Claude marketplace, supports task dependencies, which are how you express sequencing: the order in which tasks need to happen. Blocking and unblocking of tasks is automatic, a feature the listing words as "Express sequencing with auto-block/unblock." As an example, you could make a deployment task depend on a testing task to record that testing comes first, and let Saga's automatic blocking and unblocking handle the rest of that relationship.